**Bare paths and `@` paths in the `ant` CLI**

Flags that take a file path in `ant`, the Claude API's command-line tool, accept a bare path:

```bash
ant files upload --file ./report.pdf
```

An `@` path does something different. Prefixed with `@` and wrapped in quotes, it inlines the file's contents into a string-valued field of a stdin document (a body on standard input) or a structured flag value:

```yaml
system: "@./prompts/researcher.txt"
```

That line fills the `system` field with the text of `researcher.txt`.